**Choosing an API key that can sign members out**

In a Claude Enterprise organization, not every API key may sign a member out of Claude. A key without the right scope is rejected with `403` when it calls `POST /v1/organizations/users/{user_id}/sign_out`, the Claude API's beta Sign Out User endpoint. Checking the key's scopes is therefore one step in diagnosing that status. The scope the key needs is `write:members`.